Comments are the only part of a Security posture attestation that a Claude Enterprise organization's own key protects; the remainder of each attestation falls outside it. A plugin version in the Plugins API has six items under that key: its files, release notes, version number, description, display name, and the list of components like skills and commands. Both rules describe the scope of a customer-managed encryption key (CMEK).